# Design note: cost ownership for a support-ticket agent on the Claude API

**Context.** Our example team runs an agent that routes support tickets through the Claude API. A first optimization pass is finished, and this note records how the team will handle cost from here.

**Decision 1: no cost change ships without the eval.** An eval here means a suite of tickets with known correct routings, scored as a pass rate. The Claude Cookbook guide "Cost Optimization on the Claude API", published August 9, 2026, says that a robust eval suite is required when optimizing your own workloads, in order to avoid severe quality regressions. Lacking one, the team could not distinguish a saving from a regression. The required pass rate is the constraint, and cost per completed ticket is what gets minimized.

**Decision 2: today's configuration is provisional.** The current setup sits on the cost-quality frontier, where nothing cheaper meets the same pass rate. Optimization is iterative, and that frontier will not stay put. Three developments move it: the ticket mix or the agent's duties change, a new model is released, or the eval grows as production sends edge cases that the original suite missed. A configuration that passes every case now has only been measured against the cases the team has collected so far.

**Decision 3: commercial terms go through a different channel.** Engineers own whatever a request parameter can set. Pricing outside that, such as a committed-use discount, is a matter for the Anthropic account team. The team will open that conversation once its steady-state spend on the Claude API is material.